`.NewStreaming()` is the Anthropic Go SDK's call for streaming a Claude Messages API response, and `message.Accumulate()` gathers the events into a `Message` identical to what `client.Messages.New()` returns. The C# SDK has a matching set of names. There, `.CreateStreaming()` starts the stream and `.Aggregate()` collects its events, producing the same `Message` that the non-streaming `client.Messages.Create()` gives back.